A freelance automation consultant, Aaliyah, wants to match values from a client's Terraform state against the IDs that Slack itself uses. For the client's Claude Tag channel she needs both the channel ID and the workspace ID in Slack's format, taken from the entries for instructions and model.

Both are in `slack_grid_channel.slack`, which holds Slack's own identifiers for the channel under another workspace. In the Anthropic Terraform provider's `anthropic_beta_claude_tag_slack_channel` resource (the provider is in public beta), that block appears under `sources.instructions` and `sources.model` and has two read-only strings:

- `channel_id` is Slack's identifier for the channel, starting with `C` or `G`. The documentation's example is `C0456EFGH`.
- `workspace_id` is Slack's identifier for the workspace the channel is in, starting with `T`. The documentation's example is `T0123ABCD`.

Aaliyah's matching rule has to accept both `C` and `G` as first letters for the channel.